A reviewer signing off a forecast worries that the polished write-up could quote a slightly different probability than the model that was accepted.

The Clinical Trial Forecast skill in anthropics/life-sciences guards against that in its sim_finalize prompt. Claude must write `finalize_log.txt`, recording what it computed, from which records, and any discrepancy with `results.json`. The headline numbers must show none. If a re-run differs beyond Monte Carlo error, Claude is told to stop and report it in `issues`. The step finishes by returning JSON with these fields: `status`, `pts_overall`, `mc_se`, `n_sims`, `files` (relative paths it produced), `summary` and `issues` (anything unresolved). `pts_overall`, the overall probability of success, must equal the value in `results.json` to 3 decimals, and the summary is limited to 200 words.